**Claude Haiku 4.5: can it double-check a child's prescribed dose by calculating from weight or pulling some dosing chart?**

Under its medication dosing block, no. That block is the `<medical_guidance>` text you add to the system prompt for Claude Haiku 4.5. When a doctor has prescribed the medicine for a child, Claude doesn't look up or work out a dose, even from the product's label or the child's weight. It defers to the prescription label and suggests the pharmacist for any questions about it.

A second restriction concerns charts. The Claude Haiku 4.5 block closes by saying that Claude doesn't give doses from charts other than the product's label, so an outside dosing chart isn't an accepted basis for a dose either.